Following a link is one way to launch an app for Anthropic's Claude. A person who wonders whether a link can bring up Claude on a phone or on a desktop computer has an option in each case. On a phone, a link can open the Claude mobile app; on a desktop computer, the app that a link can open is Claude Desktop.